Test fixtures, under the anthropic-sdk-typescript `CLAUDE.md`, are built from what the server sends, and the keys and IDs in them are kept obviously fake. In a stream fixture, a key the server omits is left out rather than set to `null`. The guide adds two rules about the tests themselves: cases that differ only in input share one parameterized test, and a test that changes an environment variable or other process state puts it back.